**Running tools for a session you already claimed**

A market-research startup builds report-writing agents on Claude Managed Agents (beta), with a self-hosted sandbox environment. Its own scheduler already claims the work. The developer only needs something to execute the agent's tool calls, ideally several at once across session threads, and has begun hand-writing a dispatcher.

The session tool runner fits: it runs tool calls for a single session, given the session ID and a tool list. It is `client.beta.sessions.events.tool_runner()` in Python, `client.beta.sessions.events.toolRunner()` in TypeScript, and `client.Beta.Sessions.Events.NewToolRunner()` in Go.

Pass the tool list as `tools` (Go: `Tools`). For concurrency, it takes the same `max_concurrent_calls` option (TypeScript: `maxConcurrentCalls`; Go: `MaxConcurrentCalls`) as `EnvironmentWorker`, the end-to-end worker helper. That option sets how many of a session's tool calls can run at the same time and defaults to 1. With a higher value, the tools must be safe to call concurrently.